**Renaming a vault in the Claude API's Managed Agents beta**

*Our team gave a credentials vault a confusing label when we first set up our agents, and I'd love to fix it. How do I rename it, and is there a limit on how long the name can be?*

Send the new name as `display_name` in the body of `POST /v1/vaults/{vault_id}`, the Update a Vault endpoint of the Claude API's Managed Agents beta. The parameter is optional, accepts a string or null, and sets the vault's updated human-readable name. A name has to be between 1 and 255 characters long, so an empty string is too short and anything over 255 characters is too long.

```json
{
  "display_name": "Example vault"
}
```